An exception in the middle of a wait shouldn't strand background jobs or lose finished output. Anthropic's example Python async tool loop for the Claude Messages API covers this however it stops, a failed request included. Final results that were never sent get written into `messages`, the work behind each call still marked `"running"` is halted, and each of those calls is closed with a `failed` result. All of it happens in the loop's `finally` block.